In a spreadsheet, the developer of a language-learning app has two columns: a cheap Claude model and a top-tier one. The cheap one grades most exercises well but stumbles on tricky essays, while the top-tier one costs too much to grade everything. The developer assumes one column has to win.

Claude Platform doesn't force that choice, because one application can use several models. A multimodel strategy puts a lower-cost model alongside a frontier model, meaning a highly capable one, and arranges the work so the lower rate covers most tokens.

Two patterns are common. An executor does the work and escalates hard decisions to an advisor, or an orchestrator delegates bulk work to lower-cost workers. Occasional tricky essays point toward the first. The guide "Optimizing for cost and intelligence" covers both strategies, with measured examples and implementation options.